A research computing manager is rebuilding the university's shared cluster and wants Claude Science kept off servers and clusters until the work is finished. She is an Owner on an Enterprise plan.

Members can reach such machines in two ways, remote control and SSH, so she turns off both **Remote Control** and **SSH** under **Remote compute** in **Organization settings > Claude Science**. These settings exist on Team and Enterprise plans once Claude Science is set up, though not yet for every organization.

Blocking SSH needs Claude desktop app version 18.57950.2 or later, so members' app versions matter. The **SSH** setting also applies to the standalone app, and changing **Remote Control** also changes it in Claude Code.

When the cluster reopens, she doesn't have to enable both. She can allow **SSH**, where shell commands run with no sandbox, and leave **Remote Control** off.